**Comparing kinds of ICD-10-CM codes: unspecified, other specified, complication and add-on**

The icd10-cm-skill in Anthropic's Claude for Healthcare plugin draws firm lines between several kinds of diagnosis code that are easy to confuse. Each one depends on what the clinician documented.

| Kind of code | When the skill uses it | Examples |
|---|---|---|
| Unspecified | The note does not subtype the condition | .9, .50, .909 |
| "Other specified" | The note names a specific subtype that has no code of its own | .8, .59 |
| Complication or subtype | The clinician's own assessment states the link | "T2DM with hyperglycemia" only if the assessment says so |
| Add-on | Alongside its base code, never in place of it | I1A.0 with I10 |

Unspecified codes are treated as correct rather than as a fallback. The skill's examples are J45.909 for asthma with no severity, L40.50 for psoriatic arthritis with no subtype, E11.9 for type 2 diabetes with no complication linked in the note, and B19.20 for hepatitis C whose chronicity is not documented.

"Other specified" is a different thing. It requires a named subtype, so a note that documents no subtype receives the unspecified code, not "other".

Complication codes cannot be assembled from data. Labs, vitals and imaging findings do not by themselves make a complication codable: an elevated A1c does not establish "T2DM with hyperglycemia", and an echo finding does not establish the heart-failure subtype, unless the assessment states it. When the assessment names a condition without the complication, the condition is coded unspecified.

Add-on codes behave differently again. Resistant hypertension, I1A.0, is assigned in addition to I10, and whenever an add-on is used its base code stays on the claim.